**Parsing the response of an allowlist read**

Code that handles a successful response from `GET /v1/organizations/ip_allowlist`, a beta endpoint of the Claude API, finds four top-level fields. The allowed address ranges are in `ip_ranges`, and a version string for those ranges is in `ip_ranges_version`. The enforcement state is in `enforcement`. The fourth field, `type`, carries the value `"ip_allowlist"`. Together these fields make up the object named `BetaIPAllowlist`, which represents the organization's IP allowlist.